A research director at a nonprofit wants to hear from far more workers than her small team can interview, but she is unsure which tasks to hand to AI and which to keep. Bulbul Gupta, CEO and President of Pacific Community Ventures (PCV), a Bay Area community lender that also does research, explained PCV's dividing line to Anthropic in June 2026. On the research side, Gupta said, Claude helps PCV reach many more people, while the analysis is still done by humans on the team. In her words: "Reaching more people is one thing. Deciding what their feedback actually means is the part that stays with us." At PCV, then, Claude widens the reach and staff interpret what comes back.